**Your organization may already be approved**

Before contacting anyone, find out whether a Claude Console organization you belong to already has access. If one does, signing in to the Claude Console and switching over to that organization is the step to take. If none does, your Anthropic account team is the contact for requesting access to self-hosted Claude Managed Agents.